Two founders run a secondhand textbook marketplace on a thin budget. Buyer and seller messages wait in one inbox until someone reads them, and the founders want each one sent to the right queue quickly without a large model bill. Speed and cost are their two constraints.

Claude Haiku 5.5 matches both. It is the fastest and most cost-effective current Claude model, which is why it suits support ticket routing through the Claude API. Its model ID is `claude-haiku-5-5`. In the Python SDK, they store the ID once and pass it as `model` on each classification call:

```python
client = anthropic.Anthropic()
DEFAULT_MODEL = "claude-haiku-5-5"
```

If their categories someday multiply into a large volume, or the classification starts to require deep subject matter expertise or complex reasoning, the larger Sonnet model is an option.